`requestOptions: ['transporter' => $streamingClient]` is the argument that selects the HTTP client for a single request in Anthropic's PHP SDK. For Claude Managed Agents (beta namespace) it goes on `streamStream()`, which opens a session's event stream and needs a streaming Guzzle client, since PHP's default buffered client never returns on that stream. Because the option is set per request, the `Anthropic\Client` object is otherwise untouched, and calls such as `events->send()` continue on the default client.

```php
$streamingClient = new GuzzleHttp\Client(['stream' => true]);
$stream = $client->beta->sessions->events->streamStream(
    $session->id,
    requestOptions: ['transporter' => $streamingClient],
);
```